**I need a cost forecast for an agent that combines Claude's computer use, bash, and text editor tools. What goes in it, and how do I check my math?**

Start from standard tool use pricing, which computer use follows. Beyond the overhead of declaring the tool, budget for screenshot and zoom images that you return in tool results, since they are billed as image input, and for the tool execution results sent back to Claude, which also consume tokens. The bash and text editor tools aren't folded into the computer use figures: each has its own token costs. To check, call the token counting endpoint for an estimate before you send a request, then read `usage` in the response for the exact count.